**Getting the session credential from a spawn script into the sandbox**

A spawn script starts one sandbox per session in self-hosted Claude Managed Agents (beta), and the worker inside needs that session's credential. The script finds it on standard input, in the `secret` field of the work item JSON, and places it in the sandbox's environment under the name `ANTHROPIC_WORK_SECRET`. This Bash script uses `jq`:

```bash
#!/bin/bash
ANTHROPIC_WORK_SECRET="$(jq -r '.secret // empty')"
export ANTHROPIC_WORK_SECRET
exec docker run --rm \
  -e ANTHROPIC_SESSION_ID -e ANTHROPIC_WORK_ID \
  -e ANTHROPIC_ENVIRONMENT_ID -e ANTHROPIC_BASE_URL \
  -e ANTHROPIC_WORK_SECRET \
  your-image
```

The `ant` CLI command that claims work and supplies this JSON is `ant beta:worker poll --on-work ./spawn.sh`.